**Clients that expect an event for every piece of agent text**

Some clients are written on the assumption that everything the agent writes reaches the stream as a message event. That assumption needs review before such a client handles a Claude Managed Agents (beta) session created with `async_tools` set to `{"type": "enabled"}`, which lets the agent work during tool calls. In those sessions, the client must not depend on receiving an `agent.message` for all of the text.